**Troubleshooting: listing chats returns `permission_error` from the Compliance API**

*Symptom.* A script reads the Activity Feed without trouble using a Console Admin API key, then tries to list chats and receives a 403:

```json
{
  "error": {
    "type": "permission_error",
    "message": "Missing required scopes. Got: ['api:admin', 'read:compliance_activities'] Needed one of: ['read:compliance_user_data', 'read:org_audit']"
  }
}
```

*Why the feed cannot substitute.* The Activity Feed is an event log of who did what and when: authentication, chat creation, file uploads, project changes, administrative actions, and similar resource events. It holds neither the prompts that users typed nor the answers that Claude gave.

*Fix.* Call the chat, message, and file endpoints with a Compliance Access Key that carries `read:compliance_user_data`. That one key and scope also cover session transcripts, through both the local session endpoints (sessions on users' machines or in Claude add-ins) and the remote session endpoints (sessions in the cloud), so no second key is needed.

*When the fix does not apply.* All of these content endpoints serve Claude Enterprise content only. Claude Console workloads, and Claude API workloads authenticated with an API key, expose administrative and resource events through the Activity Feed but no prompt text or model responses. The single exception is a flagged message returned by the Safety Cases API.

*A follow-on surprise.* After the key works, the feed may mention a chat whose content is gone. The two data sets are retained independently. The feed keeps 6 years of organization activity, with new events queryable within 1 minute. Chat, file, and project content follows the retention rules configured for the organization, which are indefinite by default, unless a user deletes the content sooner.